**New to EFS here. What exactly is a Safety Case, and where would I see one on Google Cloud?**

A Safety Case is what Enterprise Frontier Safeguards (EFS, in beta, or Preview in Google Cloud's terms) produces when automated review finds possible misuse. On Claude Models on Google Cloud (Google managed), it shows up in your own bucket, under:

```
gs://YOUR_BUCKET/review-cases/
```

Two details differ from EFS pages written for Claude Platform. The path contains no organization ID, so don't look for a folder named after your organization. The case's ID is a UUID, and it doesn't start with `rvc_`. A filter that expects either one will miss your cases. Each case needs a response within 7 calendar days, or Anthropic may take action.